Where the calls come from determines which tunnel your private Model Context Protocol (MCP) servers need:

- **From the Messages API or Claude Managed Agents:** connect the servers to a workspace with an MCP tunnel on Claude Platform (research preview).
- **From claude.ai:** set up an MCP tunnel in Claude Enterprise separately.

The first does not serve claude.ai. Plan the Claude Enterprise tunnel as its own deployment, since its security model and network requirements are defined separately.